**`BetaSkill` and `BetaContainerSkill` (Anthropic TypeScript SDK, beta)**

`BetaSkill` changed meaning in version 0.122.0 (2026-08-27) of the Anthropic TypeScript SDK. It had been the beta Messages type for the `{type, skill_id, version}` entry in `BetaContainer.skills`, and that type was renamed `BetaContainerSkill`. The freed name went to the Skill object returned by `client.beta.skills.create()`, `retrieve()` and `list()`, where it replaced `SkillCreateResponse`, `SkillRetrieveResponse` and `SkillListResponse`. On the request side, `BetaSkillParams` kept its name.